**When a managed setup keeps the simulator from opening**

A developer whose organization manages Claude Code can have Xcode ready, ask Claude to run an iOS app, and still see no simulator view. One possible reason lies with the organization instead of the Mac: a policy may have disabled the simulator tools. That setting is worth checking whenever the iOS Simulator pane, the public beta feature of Claude Code Desktop on macOS, doesn't appear in a managed environment.